An on-call lead at a logistics company is tired of digging into outages by hand and wonders how much code a first agent for that kind of investigation would take. He is looking for a worked example of the same job.

One exists in the Code w/ Claude 2026 workshop "Ship your first Managed Agent," held in San Francisco on May 7, 2026. Attendees built and shipped a working incident-investigator agent on Anthropic's Managed Agents platform, and the whole build fit in six functions. Those functions covered defining an Agent, an Environment and a Session, then streaming events and wiring up custom tools. The example matches his problem because the agent built in the workshop was itself meant for investigating incidents.